Code understanding, security and infrastructure reliability were the three main factors behind one developer tool company's choice of Claude on Google Cloud, according to a customer case study from Anthropic. The company, Augment Code, reached the decision after trying multiple AI models. It makes AI-powered tools for teams that work with enterprise software systems.